**Issuer-side key permissions**

Key permissions are set at the service that issued the key, and the security settings of Claude Managed Agents (beta) do not limit them. This matters because an agent can be tricked into running a script in the sandbox. Such a script could send the agent's key to an outside host, or it could use the key to read every customer's orders. Restrict what the key is permitted to do at the issuing service.